Taking a workspace off a workload identity federation rule in the Claude API is done with a `DELETE` request to `/v1/organizations/federation_rules/{federation_rule_id}/workspaces/{workspace_id}`. The rule is named by `federation_rule_id` and the workspace by `workspace_id`. Authentication is an `org:admin`-scoped OAuth access token from `ant auth login --scope org:admin` or a federation rule, never an Admin API key. The beta operation's name is Remove Federation Rule Workspace.